A reconciliation analyst is staring at dollar totals that will not tie out and wants a likely cause. When a TRES Finance Ledger Reconciliation export includes a `raw_data` tab, which is not always present, the playbook of the `tres-report-analyzer` skill in the TRES Finance plugin for Claude Code gives Claude three tasks there. First, filter the Slippage (T) and Slippage ($) columns for non-zero values and report their count and total. Second, count the False entries in the Has Price? column, because missing pricing causes fiat check gaps, which may explain the analyst's problem. Third, look for patterns among the failures: the same wallet, the same platform or the same asset recurring.